**Q: `AuthMode.proxied` takes a `headers` dictionary. That's where beta headers go in the Claude Swift package, right?**

That dictionary has a different job. In Claude for Foundation Models, the beta Swift package for Apple's Foundation Models framework, `.proxied` routes requests through your own back end, and its `headers` travel on every request so that your proxy can authorize the caller:

```swift
ClaudeLanguageModel(
  name: .sonnet5,
  auth: .proxied(headers: ["X-App-Token": "..."]),
  baseURL: URL(string: "https://api.example.com/claude")!
)
```

Beta headers for the Claude API are among the features that the package does not make available. Apple's Foundation Models provider protocol cannot represent them, and the package surfaces only what that protocol can express.